Once 3.1% of turns were paused, the 1-hour prompt cache cost as much as the plain 5-minute cache in Anthropic's issue-triage job on Claude Fable 5.1. Fewer pauses favored the short duration with its cheaper writes, and more pauses favored the long one. That 3.1% is the break-even point between the two durations, and it was measured for this model on this workload.